Consistency was the trait that set Claude apart when the cybersecurity company Kai tested models side by side for its autonomous defense platform, which applies Claude Sonnet and Opus models according to the task. "The combination of analysis, depth, and instruction-following held up across the volume and variety of inputs our customers bring to the platform every day," said the executive who named that trait, Kai's CTO and co-founder Damiano Bolzoni.